**Review notes: a draft paragraph about Anthropic's certifications**

A writer submitted this paragraph for a product overview:

> "All Anthropic products are HIPAA certified. Anthropic also holds ISO 27001 for AI management and ISO 42001 for information security."

The paragraph has four problems.

**The opening is too broad.** The credentials being described are the ones Anthropic lists for its commercial products, such as Claude for Work and the Anthropic API. "All Anthropic products" should be replaced with that scope.

**"HIPAA certified" changes the claim.** What Anthropic offers for those commercial products is a HIPAA-ready configuration, and a BAA is available. The draft should use that wording and keep the mention of the BAA, which it currently drops.

**The two ISO subjects are swapped.** Information Security Management belongs to ISO 27001:2022. AI Management Systems belongs to ISO/IEC 42001:2023.

**The identifiers are incomplete.** Both names lack their year, and the second also lacks "/IEC". The full forms are ISO 27001:2022 and ISO/IEC 42001:2023.

Suggested replacement for these sentences:

> "For its commercial products, such as Claude for Work and the Anthropic API, Anthropic offers a HIPAA-ready configuration with a BAA available. For the same products it maintains ISO 27001:2022 (Information Security Management) and ISO/IEC 42001:2023 (AI Management Systems)."